An IT administrator manages field devices that are supposed to lock or wipe themselves if they go missing. After one is left in a taxi, she asks whether a thief could ever stop that protection from firing.

A case from Booz Allen's security work, reported in Anthropic's article of October 6, 2026, shows one way it could happen. A Claude Mythos-class model found a flaw in code that runs when a device first powers on, before the operating system loads. That code decides whether the device should lock itself or erase its data, using a security key stored on the machine.

The key had been left unprotected. The operating system it was meant to restrain could swap in a key an attacker controlled and then feed the machine instructions it would trust. An attacker could hold off the lock-or-erase step indefinitely, keeping a lost, stolen or compromised device fully accessible.